A few minutes' pause and a retry is the response when Anthropic couldn't run its check on your customer-owned bucket, and repeated occurrences go to your Anthropic account team. The Admin API signals this with a 503 on the External Storage activate request, or on attach for Amazon S3 (Enterprise Frontier Safeguards, beta). Refused details produce a 400 on activate instead, with a `message` to follow: AWS account ID, bucket name, or region on Amazon S3; region, project number, or bucket name on Google Cloud Storage. Neither error includes `error.details.error_code`.